**Google Drive and Asana connectors alongside a CRM in Claude.ai**

The Google Drive and Asana connectors, added next to a CRM connector such as HubSpot, let Claude correlate additional factors with sales performance in Claude.ai. A connector links Claude to current data in one of the user's tools. Claude can pull competitive intelligence from Drive while analyzing win rates to understand what is influencing deals. It can also cross-reference Asana milestones with pipeline velocity to see how product launches affect sales momentum.